Among the functions of the Shippo plugin for Claude are two that concern addresses and deliveries. It validates and standardizes addresses, and it tracks packages across carriers. Shippo's Claude marketplace listing names both, and it gives confirming an address before shipping and checking a delivery status as examples of what a user can ask for.